The Day AI Connector for Claude has four tools for pages, views and charts, according to its Claude marketplace listing: `create_page`, `update_page`, `create_view` and `create_chart`. Pages have both a create tool and an update tool in the list, while views and charts each appear with a create tool. Day AI describes itself as an AI-Native CRM, or customer relationship management system, built on data from emails, chats and meetings.